**How big should the sandbox workspace be once files are copied?**

*I'm editing sandbox values for self-hosted Claude Managed Agents on Kubernetes. I found the on switch, but is there a storage setting as well?*

There is. Along with setting `sandbox.files.enabled` to `true`, set `sandbox.workspace.size` high enough to hold a session's attached files, its outputs, and its working directory. Do both in each environment's sandbox values file, then upgrade the sandbox chart:

```bash
helm upgrade cma kubernetes/chart --namespace cma -f cma-values.yaml --wait
```

Run it once per environment, with that environment's Helm release name, namespace, values files, and any `--set` options. Beforehand, push the `cma-filesync` image and build every sandbox image with your release archive's scripts and `ant` version.